A website accessibility scanner sends many agents across a customer's pages in the background. The developer wants a progress display and a way to inspect what each agent found. He also plans to have the lead agent return to one page's reviewer afterward and ask for more detail.

The scanner uses a dynamic workflow in Claude Managed Agents (beta): a program the agent writes to run many agents in phases, executed by the server as one workflow run. The first two goals work. He can follow the run by its phases and read each of its threads. The third does not, because the agent cannot send follow-up messages to a run's threads, and the server archives each one by the end of the run. For reviews that need further questions, he should use subagent delegation, where a subagent's thread stays available until he archives it.